When a regulated workflow requires an audit trail, Claude Cowork is a poor fit, because neither audit logs nor data exports record what happens in it. One route to Cowork session transcripts does exist, and it is restricted by plan: only Claude Enterprise organizations can get them. The interface that returns those transcripts is the Compliance API.